# Review briefing: conventions for the assistant-ui × Claude Managed Agents quickstart

Anyone reviewing a change to `managed-agents/assistant-ui` in anthropics/claude-quickstarts can check it against four rules that the project's CLAUDE.md sets.

**Session ownership.** Look at any route under `app/api/sessions/[id]/`. It must run the id through `ownedSession()`, from `lib/owned-session.ts`, before making any call to the API. A download route must go further and confirm that the file belongs to the session in question. A file route that is not tied to a session should not be added at all.

**Reducer purity.** Reject fetch calls, React and clocks in `lib/managed-agents/reducer.ts`. Leaving them out is what makes the file testable and what makes a replayed conversation match the live one.

**Copy-in components.** Four locations hold code that assistant-ui copies into the project through `npx assistant-ui add ...`: `components/assistant-ui/`, `components/ui/`, `hooks/` and `lib/utils.ts`. They should be regenerated, not edited by hand. Interface code written for the quickstart itself belongs in `components/tool-uis/` and `app/`.

**Names.** The Anthropic SDK client is called `client`, both in code and in documentation:

```ts
const client = new Anthropic()
```

The acronym "CMA" is never used. The product is written as "Managed Agents" or "Claude Managed Agents", and it is spelled out in identifiers and file names too.